The two opening checks for an exposed Claude Enterprise MCP tunnel token decide which response applies, and they run in order. The first looks at the tunnel's page: a **Beta** badge, a **Beta token** or a missing **Connect tokens** section means starting at the response for a research preview tunnel. The second looks at scope. If both setup and connect tokens, or anything else such as stored keys, a host or an Owner's account, could be exposed, check when to respond to a compromise.